**Effort mismatch and its effect on the screen**

An effort mismatch occurs when the cost of a Claude tier's low-effort cell is projected from a token profile recorded at some other effort level. The resulting figure is too high by roughly the effort ratio between the two settings. The direction of that error matters at the cost-plausibility screen, which chooses the tiers for an eval-driven model × effort search. An inflated projection pushes toward exclusion, and a wrongly excluded tier disappears silently even if it would have been the cheapest option.